**Sandbox status on the remote host**

The sandbox status on the remote host is something that administrators can check for SSH remote sessions in Claude Desktop on third-party (3P). They can also refuse sessions on a host without a working sandbox. The host is the machine reached over SSH where the Claude Code engine performs every file read, edit, shell command and git operation. SSH remote sessions require Claude Desktop 1.40609.0 or later.